Claude Opus 4.7 calibrates response length to the complexity of the task and is less verbose by default than Opus 4.6, according to Anthropic. Simple lookups get shorter answers, and open-ended analysis gets longer ones. Anthropic's April 16, 2026 guidance says that a use case relying on a specific length or style should state it explicitly in the prompt. Anthropic also found that positive examples of the desired voice work better than negative "Don't do this" instructions.